**Why do responses from Claude Platform on AWS carry two different request identifiers? Which goes to whom?**

One comes from each company involved, and every response includes both as headers.

| Header | Role | When to use it |
| --- | --- | --- |
| `x-amzn-requestid` | AWS request ID, primary | Investigating through AWS tooling or contacting AWS support |
| `request-id` | Anthropic request ID, secondary | Contacting Anthropic support |

The AWS value is the one indexed in AWS CloudTrail, so search with `x-amzn-requestid` when you want to match a response to a CloudTrail record. For a ticket with Anthropic, quote `request-id`. Recording both with each call leaves you ready for either conversation.